Mei asked Claude Code to check her build queue every seven minutes, and Claude replied that it had picked a different cadence. She wants to know what timings she can actually ask for.

The `/loop` command schedules fixed intervals through cron. An interval can lead the prompt as a bare token or trail it as a clause:

```text
/loop 30m check the build queue
/loop check the build queue every 2 hours
```

The supported units are `s` for seconds, `m` for minutes, `h` for hours, and `d` for days. Because cron has one-minute granularity, seconds are rounded up to the nearest minute. An interval that doesn't map to a clean cron step, such as `7m` or `90m`, is rounded to the nearest interval that does, and Claude reports what it picked. That rounding explains Mei's result.